**Admin Briefing: Rolling Out the Claude Add-ins for Excel, PowerPoint, Word and Outlook**

This briefing covers four points for an administrator who is preparing to deploy Anthropic's Claude add-ins: release stage, eligibility, deployment route and one Enterprise capability.

**Release stage.** Three of the four add-ins are out of beta. Anthropic announced general availability for Claude for Excel, Claude for PowerPoint and Claude for Word, and announced at the same time that Claude for Outlook was entering public beta.

| Add-in | Status at the announcement |
|---|---|
| Claude for Excel | Generally available |
| Claude for PowerPoint | Generally available |
| Claude for Word | Generally available |
| Claude for Outlook | Public beta |

**Eligibility.** Any paid Claude plan qualifies, and people on Mac and people on Windows can both use the add-ins. These terms cover all four, so the public beta status of Claude for Outlook does not narrow its access to a particular paid plan or to one of the two platforms.

**Deployment route.** The add-ins come from Microsoft AppSource. An admin deploys them from there through the Microsoft admin center.

**Enterprise capability.** Organizations on the Enterprise plan can send a stream of add-in activity to an OpenTelemetry collector of their own, which is the destination that receives the streamed data. Anthropic names three kinds of data for this stream: prompts, tool calls and document references. While the add-ins themselves are open on any paid plan, Anthropic describes this streaming as something available on Enterprise.